**After I disable the Anthropic git proxy, my old credential helper in `~/.gitconfig` takes over again, doesn't it?**

It doesn't, because it no longer exists. While `--use-anthropic-git-proxy` was set, the Claude Code self-hosted runner deleted the global git config of the user it runs as, and any credential stored there went with it. With the proxy off, you have to supply credentials again. They must work without a prompt, and they must cover each git host your sessions use. That includes github.com, which Anthropic was serving until now. You can either ship the credentials in the runner image or use a `checkout` lifecycle hook, which can handle a session's initial clone. Self-hosted environments are in public beta on Team and Enterprise plans.